**A lightweight embedding model for tool discovery**

Semantic tool search for Claude needs embeddings, and a lightweight model with 384-dimensional output supplies them in the Claude Cookbook's Python recipe "Tool search with embeddings". The first time the model is used, it is downloaded from HuggingFace. Loading takes one call from the `sentence-transformers` package:

```python
from sentence_transformers import SentenceTransformer

embedding_model = SentenceTransformer("sentence-transformers/all-MiniLM-L6-v2")
```

The model loaded by that call is all-MiniLM-L6-v2, stored in the variable `embedding_model`.